**The Anthropic API from Claude Code cloud sessions**

The Anthropic API stays reachable from a Claude Code cloud session at every network access level. Claude Code's own requests go through even at **None**. Calls that your code makes also bypass the session's network allowlist, apart from certain blocked calls. Starting the week of December 14, 2026, some Claude API calls made with another organization's credential fail in Anthropic-hosted sessions at **None** or **Limited**. Your Claude Console API keys count as another organization's, because sessions run in your claude.ai organization.